Although ``content cannot be empty if `is_error` is true`` names only `is_error`, the Claude Messages API returns this 400 error for two kinds of `tool_result`: one with `is_error: true`, and one with the async tools value `status: "failed"`. The trigger is a `content` field that is missing or empty. The block below causes it. Adding text to `content` that says what failed resolves the error.

```json
{
  "type": "tool_result",
  "tool_use_id": "<id of the call>",
  "status": "failed"
}
```